Switching from an API key to a CLI sign-in or Workload Identity Federation takes effect for the Claude SDK and the `ant` CLI only after the key variable is gone. Unset `ANTHROPIC_API_KEY` in each place the code runs, not just on one machine. If the code runs both on a laptop and in CI, clear it in both. Afterward, find out which credential the CLI has picked up with this command:

```bash
ant auth status
```